**Q: For tracing, our Node service stamps `crypto.randomUUID()` at the top of every prompt it sends to the Claude API. Could something that small be why nothing is read from the prompt cache?**

Yes. Claude API prompt caching is a prefix match on the exact bytes of the rendered prompt, so a fresh UUID near the start makes each request unique, and nothing after it can match an earlier cache entry. The failure is silent.

Python's `uuid4()` and any request ID placed early in the content do the same damage. Clock calls in the system prompt belong to the same family: `Date.now()`, `datetime.now()` and `time.time()` change the prefix on every request. Move the trace ID after your last `cache_control` breakpoint (the marker that ends a cached prefix), or leave it out of the prompt if Claude doesn't need it.